**Why an Admin API key cannot change a service account's workspace role**

An administrator who holds only an Admin API key cannot use it to change a service account's role in a workspace through the Claude API. That call accepts an OAuth access token carrying the `org:admin` scope instead. Running `ant auth login --scope org:admin` provides one, and so does a workload identity federation rule (WIF for short). The endpoint with this requirement is Update Service Account Workspace Member, at `POST /v1/organizations/workspaces/{workspace_id}/service_accounts/{service_account_id}`.